# Task Following in evaluations of generated code

Task Following is the evaluation criterion that asks whether a response from Claude directly addresses what was asked and is accurate. When a prompt generates code such as Python, JSON or Regex, this criterion is evaluated by the model grader, not by the code grader. The code grader takes the other two criteria, Format and Valid Syntax. Used together, the model grader and the code grader provide a comprehensive evaluation of the generated code.